**Where in `mcp_servers` does my GitHub PAT go? I can't work out which key to use when defining a Claude Managed Agents agent.**

It doesn't go in the agent definition at all. In Claude Managed Agents (beta), the agent records the GitHub MCP server's URL and carries no authentication token. The declaration has two matching parts, a server entry and a toolset that refers to it by name:

```python
agent = client.beta.agents.create(
    name="Code Reviewer",
    model="claude-opus-5-6",
    system="You are a code review assistant with access to GitHub.",
    mcp_servers=[
        {"type": "url", "name": "github", "url": "https://api.githubcopilot.com/mcp/"},
    ],
    tools=[
        {"type": "mcp_toolset", "mcp_server_name": "github"},
    ],
)
```

In this Python example, `mcp_server_name` repeats the server's `name`, `"github"`. The token for cloning and pushing a repository is supplied later, as `authorization_token` on the session's `github_repository` resource.